`ANTHROPIC_API_KEY` is the environment variable that the Anthropic PHP SDK's main client, `Anthropic\Client`, reads for its Claude API key. Because the client picks up the value itself, the constructor call stays empty:

```php
use Anthropic\Client;

$client = new Client();
```

The variable is not the only accepted credential. The same argument-free call also works with another configured credential, such as a profile set up through `ant auth login`.